`ReviewExpiryDays` (in Terraform, `review_expiry_days`) sets how many days Safety Case files and your team's responses last in a customer-owned Amazon S3 bucket for Enterprise Frontier Safeguards (EFS), a beta feature. Summaries have an extra rule: a summary expires after 28 days when that comes sooner than the configured number. With the default of 2,555 days, a summary therefore expires at 28 days.